How much cached history is lost when fresh context arrives late in a Claude API conversation? None of the earlier turns, provided the context is delivered as a message. If a flight status update enters at turn 5, everything before turn 5 still matches the cache. Writing that update into the system prompt would instead alter the prompt ahead of all the history, since the render order is `tools`, `system`, `messages`. The behavior follows from prompt caching being a prefix match, which makes `messages` the place for dynamic context.